**Keeping an Inference hooks server working when new block kinds appear**

Strict schema validation that refuses anything outside a fixed list of block kinds conflicts with the Inference hooks protocol, which Claude Enterprise organizations use to have an AI security server allow or deny requests. New kinds of content block can be added, and novelty alone is not a permitted reason to reject a request. The server is free to look at any fields it finds on such a block, though none is assured except the discriminator. That one guaranteed field is `type`, and an unknown value there marks a forward-compatible addition.